To see which document supplied each part of a multi-document comparison, read the bracketed prefix on the log lines. For the query "Compare the investments made by Uber and Lyft", four generated sub-questions were answered one by one, and each answer began with `[uber_10k] A:` or `[lyft_10k] A:`. Those labels are the names of the answering tools, set through `ToolMetadata`:

```python
QueryEngineTool(
    query_engine=uber_engine,
    metadata=ToolMetadata(
        name="uber_10k", description="Provides information about Uber financials for year 2021"
    ),
)
```

The component doing the splitting and labeling is LlamaIndex's `SubQuestionQueryEngine`, shown in Python with Claude Opus 5.5 in the Claude Cookbook notebook of the same name, published March 1, 2024.